AI Fluency for educators is a course offered on Claude Academy. Its material includes the 4D Framework and the ways that framework applies to course design, learning objectives, and the development of assessments and learning materials with AI. The course closes with a final course quiz, which is the last step a learner reaches and the one that leads to the completion badge.